After wiring token renewal into a library-cataloguing assistant, a developer finds that a failed save surfaces the secret store's own exception at once, with no repeat attempts. The service also runs on two servers.

Anthropic's Python refresh sample for Linked billing (Claude Platform OAuth, in beta) leaves these parts to you. You implement `load_tokens(connection_id)`, which reads a connection's newest tokens from your secret store, and `save_tokens(connection_id, tokens)`, which writes them. A connection ties a customer's Claude organization to one of your user profiles. The write loop catches a placeholder type:

```python
except OSError:  # your secret store's error type
```

Replace `OSError` with what your store raises, and the write retries will run.

The two servers need attention too:

```python
connection_locks: defaultdict[str, threading.Lock] = defaultdict(threading.Lock)
```

These locks work inside one process only. Replicas need a lock that they all share, held from reading the tokens until the new ones are stored.